Owen, the IT administrator for a sales office, needs a script that reads the company's phone settings and manages the numbers set up for the account's outgoing caller display.

The Accounts tag of the Zoom Phone API holds the 4 operations he needs, as listed in the Phone reference of the Zoom plugin, a partner-built Claude plugin in anthropics/knowledge-work-plugins:

```
GET    /phone/account_settings
GET    /phone/outbound_caller_id/customized_numbers
POST   /phone/outbound_caller_id/customized_numbers
DELETE /phone/outbound_caller_id/customized_numbers
```

The first, `listZoomPhoneAccountSettings`, lists an account's Zoom Phone settings. The other three share one path and handle the phone numbers for an account's customized outbound caller ID: GET lists them (`listCustomizeOutboundCallerNumbers`), POST adds them (`addOutboundCallerNumbers`), and DELETE removes them (`deleteOutboundCallerNumbers`). Owen prefixes each path with the base URL `https://api.zoom.us/v2`.